Anthropic's 2026 Agentic Coding Trends Report names four key differences between the traditional software development lifecycle (SDLC) and the agentic SDLC, where AI agents carry out much of the work. Sequential handoffs become fluid agent flow. Instead of the human coding everything, the human guides and the agent executes. Documentation, an afterthought in the traditional SDLC, is generated inline. Manual incident response gives way to agent-assisted remediation.